While reviewing a pull request for a golf course's tee-time bot, a developer spots a filter that keeps only reply items with visible text or a function call. One item it discards looks blank:

```json
{ "type": "thinking", "thinking": "", "signature": "EosnCkYICxIMMb3L" }
```

That is a `thinking` block from a Claude Messages API response, here from `claude-opus-5-6`, and it can't be dropped during tool use. Its text is empty, yet the next request still requires it. The follow-up request should place the response's `content` in an `assistant` message as received, with the block unchanged, its `signature` intact, and its position ahead of the `tool_use` block that holds Claude's call:

```json
{
  "role": "assistant",
  "content": [
    { "type": "thinking", "thinking": "", "signature": "EosnCkYICxIMMb3L" },
    {
      "type": "tool_use",
      "id": "toolu_01T1x1fJ34qAmk2tNTrN7Up6",
      "name": "get_weather",
      "input": { "city": "San Francisco" }
    }
  ]
}
```

The review comment asks for the filter to be removed from this path.